The `fallback` block, which marks each model boundary of a server-side fallback in a Claude Messages API stream, is delivered whole, without any `content_block_delta` events. Two other kinds of block behave the same way. Server tool results, such as `web_search_tool_result`, have no deltas, and neither do `redacted_thinking` blocks unless the request asks for token estimates. Stream-reading code therefore has to accept content blocks for which no delta ever comes.